**If I hand Claude Managed Agents my GitHub token to mount a repo, I assume it sits in an env var or git config in the sandbox. Couldn't a script the agent writes just print it?**

It couldn't, because the token isn't in the sandbox. The `authorization_token` of a `github_repository` session resource is never placed inside the container. Instead, `git pull`, `git push` and GitHub REST calls against the attached repository are routed through an Anthropic-side git proxy, which injects the token after the request has left the sandbox. Those calls get authenticated, yet code running in the container, including anything the agent writes, cannot read or exfiltrate the token. The value is also never echoed in API responses.